**I assumed `messages` is append-only, so my abort code always pushes the `failed` result as an extra block. Any case where that's wrong?**

Yes. On the Claude API, a message can contain only one result for each tool call. Check what follows the async call's last result in `messages`. If Claude has responded since then, add the `failed` result as usual. If no response from Claude follows it, replace that last result with the `failed` one, because two results for the call can't sit side by side.

Be careful when the block being replaced is a progress update, meaning a later `running` result that carries partial output. Copy its output into the `failed` result's `content` before you overwrite it. Otherwise that output is lost.